**Q: I'm the tenant admin for Claude for Government, and my email is on the same domain I'm about to write a routing rule for. Will that demote me to an ordinary user and lock me out of admin?**

No, you keep tenant administration. The rule does apply to you, though. A domain routing rule decides which organization people with that email domain land in at sign-in, and when it covers your own address, it places you in that organization as well. You join with the User role, and this happens at your next sign-in. From then on you are both a User in that organization and a tenant administrator.